**What reviews Claude Tag's actions in channels and routines**

Every action Claude takes in a Claude Tag channel session or a routine run is reviewed, and the review can halt it. When that happens, members in Slack see Claude say that a permission check blocked the action. The reviewer is Claude's permission checker, whose model is Claude Sonnet 5 no matter which model drives the session or routine itself. The mode that puts the checker in charge of these reviews is auto mode.